**Synchronized output and Claude Code under tmux**

Synchronized output is a terminal capability that Claude Code probes for at startup and uses when the terminal reports support. tmux releases through the 3.6 series don't implement it. Under those versions, Claude Code's fullscreen rendering (a research preview) may flicker more during redraws than it does when run directly in your terminal. If you see that flicker, upgrade to the newest tmux, or run Claude Code in its own terminal tab outside tmux.